**Checklist: latency noise rules**

The latency noise rules set what a timing difference must clear before an eval hill-climb on a Claude-powered app counts it:

- The configurations under comparison are interleaved.
- The configuration being kept gets three full passes, and so does the baseline it is compared with.
- The measuring client and path stay fixed.
- An inconclusive result is reported as "can't tell".

They apply when cutting latency is the loop's goal.